**Code review: progress updates in a Claude API async tool loop**

The submitted loop handles async tool calls, whose work continues after a first `running` result. For a test job, it sends a request for every line of output, repeating everything printed so far. One block from its log:

```json
{
  "type": "tool_result",
  "tool_use_id": "toolu_01",
  "content": "FAILED test_login",
  "status": "running"
}
```

**Comment 1: content.** The shape is right for a progress update, which is a late result with `status` set to `running`. The text should also say that work is ongoing and name the job, as in `Job 12: 120 of 228 tests done so far. FAILED test_login`. Later blocks resend old lines; only the job ID should repeat, and the rest should be unsent output.

**Comment 2: frequency.** One update means one request plus one Claude response. Accumulate output between requests and send a single block.

**Comment 3: dropped responses after an update.** When the loop discards an empty response, it overwrites the progress update in the last `user` message with the newest text only. That erases the update's output. Build a replacement containing both outputs, and take `status` from the newer result. There is no need to strip "so far", since the API passes a late result's `status` to Claude.

**Comment 4: dropped responses after the first result.** The loop appends output to a first running result in the same situation. Output does not belong there. If the new result is still running, leave that block alone and save the output for the final result. If it must go sooner, send the request again, let Claude respond, and follow with a late result.